**Q: We've run on-call for years and I care less about single incidents than about patterns. My understanding is that Claude's incident.io connector can look across the whole org. True?**

Yes, going by the connector's listing in the Claude marketplace. It says the incident.io connector can "analyze incident trends, escalation response rates, and alert noise across your organization." That names three subjects of analysis: trends in incidents, the rates at which escalations get a response, and noise in alerts. The stated scope is the organization rather than one incident. Among the tools listed for the connector are `alert_stats` and `escalation_stats`, whose names match the alert and escalation subjects.